# Code walkthrough: timing the feed re-read in the Security posture check

The daily Security posture check compares the endpoint's current results with attestation activities stored from the Compliance API Activity Feed. Rows 10 and 11 of its decision table both send you back to the feed. Row 10 is an `attestation` in the response with no stored activity, or only ones older than `attested_at`. Row 11 is `status` `failed` with a `null` `current_value`, where the newest stored activity is absent or is not `control_failed`, so the store lacks an attestation as Failed.

These Python helpers take parsed `datetime` values:

```python
from datetime import timedelta

WAIT = timedelta(days=15)

def row10_key(control, attested_at):
    return (control, attested_at)

def row10_reread_from(attested_at, newest_created_at):
    if newest_created_at is None:
        return attested_at  # inclusive
    return newest_created_at

def wait_is_over(row, now, attested_at=None, first_failed_run=None):
    start = attested_at if row == 10 else first_failed_run
    return now - start >= WAIT
```

`attested_at` appears in all three functions. Paired with the control, it identifies a row 10 placeholder, the record that stands in for the missing activity. It is where the re-read begins when the control has no stored activity, and that bound is inclusive. With stored activities, the re-read begins at the newest one. Finally, it opens row 10's waiting period.

Row 11 takes the other branch of `wait_is_over`, because its 15 days begin with the first run that shows the `failed` `status`.

The 15 days equal the reach of the daily feed re-read. Store and flag a placeholder only if that period ends and nothing has arrived. Skip `wait_is_over` on your first run for the organization, when the placeholder is stored at once with no review.